**Calling Slack without seeing the token**

An agent can call Slack with `curl` from its sandbox shell while `$SLACK_BOT_TOKEN` shows it nothing but a placeholder. The swap to the real bot token happens at egress and is limited to requests bound for `slack.com`, because the token lives in a vault as a credential. That vault also supplies the read-only token used for GitHub, which is accessed through GitHub's MCP server. Anthropic's Daily brief quickstart, a weekday briefing agent on Claude Managed Agents, handles its two credentials this way.